`ANTHROPIC_AUTH_TOKEN` is an environment variable from which the Anthropic Python SDK can resolve Claude API credentials. It is one of three sources that a client built without arguments accepts. The other two are the `ANTHROPIC_API_KEY` environment variable and a profile from `ant auth login`.

```python
import anthropic

client = anthropic.Anthropic()
```

An explicit key, written as `anthropic.Anthropic(api_key="your-api-key")`, is meant only for code that has to inject one specific key.